Every hour, a podcast network's data warehouse job downloads all of its Claude Enterprise cloud sessions again to catch new messages. The job gets slower each week.

The Compliance API supports incremental polling. The job lists every remote session once in the default order, which is newest first by `created_at`. After that, it requests only sessions active since a given time, using `order_by=updated_at` with `updated_at.gte` or `updated_at.gt`.

```bash
curl --fail-with-body -sS -G \
  "https://api.anthropic.com/v1/compliance/apps/sessions/remote" \
  -H "x-api-key: $ANTHROPIC_COMPLIANCE_ACCESS_KEY" \
  -H "anthropic-version: 2026-10-21" \
  --data-urlencode "order_by=updated_at" \
  --data-urlencode "updated_at.gte=2026-12-03T08:00:00Z" \
  --data-urlencode "limit=500"
```

Here `updated_at` means the time of a session's latest transcript activity, and the least recently active sessions come first. Results can include sessions last active shortly before the time passed. An occasional full default-order listing is still needed, because the poll can miss activity in rare cases.